**A plain read of a Claude Tag Bundle came back `403` and the body had no `error_code`. I thought the restrictions only touched writes?**

The restriction checks on Bundle changes do skip reads, but organizations that use a customer-managed encryption key (CMEK) are a special case. In the Claude Tag API (beta, Claude Enterprise organizations only), such an organization can receive a `403` without an `error_code` on any request, and reads count.

CMEK use can produce a `403` on two other kinds of request that add nothing to the Bundle:

- A replacement of repositories or plugins that only removes entries
- The deletion of a credential or a domain entry

If your organization uses CMEK, make sure that your client handles a `403` in which `error_code` is missing.